A maker of CAD plug-ins runs two Google Kubernetes Engine (GKE) clusters, one on 1.35 and one on 1.36.3-gke.1767000. Its engineer would like a single script that installs the new self-hosted Claude Managed Agents release and also moves sandboxes from the Agent Sandbox `v1alpha1` API to `v1beta1`. One ordering won't serve both clusters, because 1.36.3-gke.1767000 is the dividing line.

- **Below that version (the 1.35 cluster):** complete the release upgrade first. Start the move only when sure of keeping the new release.
- **At that version or above:** upgrade the server chart, then follow the migration path for the cluster's GKE version in place of the upgrade guide's `helm upgrade` for the sandbox chart.

For the second cluster, which is below 1.37.2-gke.1325000, that path is to hold automatic upgrades and move immediately.